**`session.thread_status_rescheduled` compared with its neighbors**

`session.thread_status_rescheduled` reports that a thread in a Claude Managed Agents (beta) multiagent session is rescheduling after a retryable error. Two other status events on the session stream sit beside it. `session.thread_status_running` marks a thread starting activity. `session.thread_status_terminated` is what an unrecoverable error produces. The kind of error decides between rescheduled and terminated: retryable leads to the first, unrecoverable to the second. Termination has other causes too, such as archiving the thread.